A committee member points at an adjusted EBITDA figure and asks where it came from and why an expense was added back. The deal associate needs the answer to be inside the workbook itself. The datapack-builder skill, which belongs to the investment-banking plugin in Anthropic's financial-services GitHub repository, addresses this in the documentation items of the final delivery checklist that is completed before a data pack is delivered.

Every data cell must be cited from its source with comments and links, which point to document page numbers, URLs or data source references. All normalization adjustments, such as add-backs to EBITDA, must be explained. Assumptions must be documented with their rationale, and any data limitations must be noted. In a workbook that meets these items, the associate can open the cell's comment for the citation and read out the recorded explanation of the add-back.